**A `multiagent_20261001` block for a research lead**

This `multiagent` value, passed to `client.beta.agents.create` in the Python SDK, sends a Claude Managed Agents (beta) lead's reading to a cheaper worker in subagent threads and in workflow runs. `worker` is an agent created earlier on a smaller model such as `claude-haiku-5-5`. The worker's ID appears in both sub-blocks, and `inline_agents` is disabled in both:

```python
multiagent={"type": "multiagent_20261001",
            "subagents": {"type": "enabled", "predefined_agents": [worker.id, {"type": "self"}],
                          "inline_agents": {"type": "disabled"}},
            "workflows": {"type": "enabled", "predefined_agents": [worker.id],
                          "inline_agents": {"type": "disabled"}}}
```